# Questions and answers on Zoom WebSockets in the Zoom plugin for Claude

**Which part of the plugin covers WebSockets?**
The reference skill named `setup-zoom-websockets` does, and its slash form is `/setup-zoom-websockets`. It belongs to the partner-built Zoom plugin in Anthropic's knowledge-work-plugins repository on GitHub.

**At what point is that skill meant to be used?**
It comes after routing to a low-latency event workflow. Its description gives three reasons that can make WebSockets preferable to webhooks: persistent connections, faster event delivery and security constraints.

**How does a Zoom WebSocket differ from a Zoom webhook?**
According to the skill, a WebSocket is a persistent, bidirectional connection and is stateful, meaning that the connection is maintained. A webhook is a one-time HTTP POST and is stateless, so every event stands independent of the others.

**Why does the skill rate WebSockets as faster?**
It credits their lower latency to having no HTTP overhead. Webhooks are rated higher in latency because each event requires a new connection.

**Which one takes more work to set up?**
WebSockets do. The skill calls their setup more complex because it involves an access token and a connection, while a webhook needs just an endpoint URL.

**Does the skill ever advise against WebSockets?**
Yes, it names three circumstances that favor webhooks. One is a preference for simpler setup, another is having only a small number of event notifications, and the third is HTTP infrastructure that already exists.